**Six overrides for Zoom SDK authentication events**

Six methods have to be overridden by a Windows class that implements the Zoom Meeting SDK's `IAuthServiceEvent` interface: `onAuthenticationReturn`, `onLoginReturnWithReason`, `onLogout`, `onZoomIdentityExpired`, `onZoomAuthIdentityExpired` and `onNotificationServiceStatus`. Only the sixth is conditional, placed between `#if defined(WIN32)` and `#endif` in the .h file and the .cpp file alike. The partner-built Zoom plugin in `anthropics/knowledge-work-plugins` supplies a template that declares every one of them with `override`, a class called `AuthServiceEventListener`.